Expected outputs, also called gold, have an origin that `/claude-api build-eval` asks the owner of a Claude app to state: human-written, human-verified, or produced by a model, and if so which model. The answer matters for reference-match scoring, which grades an output by comparing it with the gold. When the gold derives from a model under comparison, that scoring rewards imitation of the model. The concern is strongest when the gold came from the incumbent model in a migration.